**The `remote-mcp-authless` template**

`cloudflare/ai/demos/remote-mcp-authless` is the template that Anthropic's `build-mcp-server` skill uses to bootstrap an MCP (Model Context Protocol) server on Cloudflare Workers. It is minimal, and it arrives with the `agents` and `zod` dependencies and a working `wrangler.jsonc` configuration file. The command below fetches it, with `my-mcp-server` standing in as a sample project name.

```bash
npm create cloudflare@latest -- my-mcp-server \
  --template=cloudflare/ai/demos/remote-mcp-authless
cd my-mcp-server
```